**Fable, Opus, Sonnet and Haiku**

Fable, Opus, Sonnet and Haiku are the Claude models that a developer chooses among for a job on the Claude Platform. The Claude Platform 101 course teaches a method for making the choice: run a simple evaluation on your own examples, then weigh cost and latency. The evaluation takes the place of guessing which model is right for the job.